A library's developer, Gareth, created one server object at the top of his file and uses it for every incoming call to his room-booking panel. Several librarians will use the panel from their AI chats at the same moment, and he doesn't want simultaneous calls running through the same object.

For an MCP App, an interactive UI on the Model Context Protocol, the TypeScript pattern is to build the `McpServer` inside a function and pass that function to `createMcpHandler`:

```typescript
import { toNodeHandler } from "@modelcontextprotocol/node";
import { createMcpHandler, McpServer } from "@modelcontextprotocol/server";

function createServer() {
  const server = new McpServer({
    name: "My MCP App Server",
    version: "1.0.0",
  });
  // registerAppTool and registerAppResource calls go here
  return server;
}

const handler = toNodeHandler(createMcpHandler(createServer));
```

`createServer()` is called once per request, so concurrent requests don't share a server. Gareth moves his tool and resource registrations inside the function, after the `McpServer` is constructed with its `name` and `version`.